**How often did attackers actually get somewhere in eSentire customers' environments, like spreading to another machine or encrypting files? And were those misses?**

Both outcomes were rare, and none went undetected, according to Anthropic's eSentire case study. Across nearly two million protected endpoints, attackers achieved lateral movement, meaning they reached a second device, in fewer than 0.5% of incidents. Ransomware encrypted files in less than 0.04%. Every one of those cases was detected, and the case study says the open question was how fast the attack could be stopped. These results come from 12 months of production on eSentire's Atlas platform, which uses Claude for autonomous threat investigations.